The Word error-match value is a label on a Claude for M365 metric sent to Anthropic. It applies when Word refuses an edit that Claude makes with its text or list editing tools, or a suggestion from Claude. The label says which sentence or error code on a fixed list Word's error message matches, or only that the message or error code isn't on the list. Because Word translates its messages, a matched sentence also shows that they're in English. The message itself is never included, and script-based edits aren't counted this way. No other metric, usage event, or trace or log sent to Anthropic includes the label.